**How to make a first request to Get Token Usage By Dimension on the Claude API**

Get Token Usage By Dimension is a beta analytics endpoint, `GET /v1/organizations/analytics/usage`, that reports an organization's token usage over a date range. It accepts an API key with the `read:analytics` scope, or an Admin API key. Organizations with HIPAA readiness enabled cannot use it; their requests return a 400 error.

1. Put a qualifying key in `ANTHROPIC_API_KEY`.
2. Send the request with `curl -G`, passing `starting_at`, the inclusive start of the range, as the only query parameter:

```bash
curl -G https://api.anthropic.com/v1/organizations/analytics/usage \
    -H 'anthropic-version: 2026-10-21' \
    -H 'anthropic-beta: analytics-usage-cost-2026-08-24' \
    -H "Authorization: Bearer $ANTHROPIC_API_KEY" \
    -d 'starting_at=2026-09-01T00:00:00Z'
```

The two `anthropic-` headers name the API version (`2026-10-21`) and the beta (`analytics-usage-cost-2026-08-24`). The example calls for Claude Platform on AWS and for Google Cloud (Anthropic managed) carry the same two values.

3. Read the 200 response. It is a JSON object with four top-level fields. `data` is the array of usage rows. `data_refreshed_at` is the timestamp of the export that served the response. `has_more` says whether another page exists, and `next_page` is the cursor for that page.

4. Open a row in `data`. Every row has four fields: `starting_at` and `ending_at` mark the period that it covers, `group` holds its dimension values, and `usage` holds its token metrics.

Because this request sets neither `group_by[]` nor `time_bucket_width`, a single row aggregates the whole range.